**How do I revoke a repo from a Claude Tag Bundle through the API? And can I wipe a list completely?**

Removal is an update. In the Claude Tag API (beta, Claude Enterprise organizations only), you send the list that holds the repository, minus that entry. An empty list clears every entry. This Python request drops `acme/web` from a write access list that held `acme/api` and `acme/web`:

```python
client = anthropic.Anthropic()

client.beta.organization.claude_tag.bundles.repositories.update(
    "capp_011CZkZjLP1cWxj5EtMmdgbq",
    repositories=["acme/api"],
)
```

Before sending it, look for access that the removal would leave behind. Another Bundle, for example, may still grant Claude access to the same GitHub repository.